Enterprise Frontier Safeguards (EFS), Anthropic's beta Zero Data Retention (ZDR) offering, does not have to be turned on for a whole organization. On Claude Platform it is enabled one workspace at a time. Turning it on for one workspace leaves the organization's other workspaces unchanged, and that includes any workspaces set to **Legacy ZDR**.